An orchestra's ticket-office developer posts friendly notices such as "model changed" when someone adjusts Claude in Slack. Today the notices read "default_model", and one edit to when Claude replies produced two cryptic lines.

Those are the names that the Claude Tag Activity Feed puts in `updated_fields` on a `ccr_agent_updated` event. The `model` setting is listed as `default_model` and `environment_id` as `default_environment_id`. Every `reply_mode` change lists both `self_sleep` and `wake_level`, so the pair stands for one edit. A Python set collapses it:

```python
SETTING = {
    "default_model": "model",
    "default_environment_id": "environment_id",
    "self_sleep": "reply_mode",
    "wake_level": "reply_mode",
}
changed = {SETTING.get(n, n) for n in event["updated_fields"]}
```

Here `event` is the parsed feed event. The Claude Tag API is a beta open only to Claude Enterprise organizations.